**Two blind spots of the per-round analyzer**

In the `/claude-api hillclimb` workflow, a Claude-powered app is improved against a fixed eval in rounds: run the eval, read the failures, change the artifact being tuned, and run again. Each round, an analyzer reads failing transcripts and names the "single behavior that most often costs the grade." When two or three consecutive rounds leave the test score inside the noise band, the workflow spends a round sorting the remaining train-split failures by root cause. That sorting exposes two patterns the analyzer cannot see.

The first is the long tail. Because the analyzer always picks the worst bucket first, it never gets to the many small buckets that cost one or two cases apiece. The remedy is a breadth pass, a one-shot round in which minimal coverage for every uncovered dimension is drafted in parallel and applied together. It fits a specific picture: categorization shows about a dozen dimensions, each responsible for two failures or fewer, and the artifact covers none of them.

The second is mid-run grader drift. The eval was shown to be trustworthy before the loop began, yet a rubric can still be subtly wrong for one feature, and a canonical answer (the reference the grader treats as correct) can go stale. Neither produces an implausible jump in the score. The symptom is quieter: one feature stays flat whatever content is added for it. The working threshold is three rounds. Once a bucket has resisted three rounds of content that looks correct, its rubric gets re-read before a fourth round is written.

The two patterns differ in what the artifact contains. In the long tail, the small dimensions have no coverage. With drift, correct-looking content has already been added and the grade has not responded.